**Tier-based roles in Claude Enterprise**

Tier-based roles are one of four common patterns for structuring custom roles in a Claude Enterprise organization. The admin creates distinct tiers: "Full Access" with all features, "Standard Access" with most features, and "Restricted Access" with minimal features. Each member goes into exactly one group, and that group is assigned to one tier. For most organizations, the recommended pattern is a different one, base plus additive roles.